**Q: Two of our documents agree on a point. That should earn a high-confidence rating in the Brand Voice guidelines, shouldn't it?**

Two sources fall short of that level. The guideline-generation skill in Tribe AI's Brand Voice plugin for Claude Cowork scores each section of the guidelines using the methodology in `references/confidence-scoring.md`, with three levels:

- **High confidence**: 3+ corroborating sources, with explicit guidance found.
- **Medium confidence**: 1-2 sources, or inferred from patterns.
- **Low confidence**: a single source, inferred, or conflicting data.

By those definitions, a section backed by two agreeing documents matches medium confidence. Reaching high takes at least three corroborating sources along with explicit guidance, and conflicting data belongs in the low category.